A monitoring product has a tool that returns thousands of log lines per server. Users ask Claude things like "which servers hit disk errors overnight?", and the answer is a handful of names, yet every log line passes through Claude's context and counts as tokens.

Programmatic tool calling (PTC) on the Claude API moves that sifting into code. Claude writes a script that invokes tools as functions inside the code execution container, and tool results go to the script. The script handles them with normal control flow: it can loop over the servers, filter for disk errors and branch on what it finds. Only the script's final output returns to Claude. Token cost scales with that final output, here a short list of servers, and not with the intermediate log data.